`STOREFRONT_MCP_UNSAFE_ALLOW_NO_AUTH` is the environment variable that lets storefront-mcp-server, in the `anthropics/commerce-agents` repository, use a host other than loopback. Setting `STOREFRONT_MCP_UNSAFE_ALLOW_NO_AUTH=1` is a statement that your authenticating gateway is in front of the server. Without that setting, the server refuses every non-loopback host. The README points to the module `commerce_common.mcp_server` for this behavior.